# Worked example: one MCP client session with a project server

An editor connects to a Model Context Protocol (MCP) server (specification version 2026-07-28) that exposes project files as resources.

The editor begins with `resources/list`. One returned resource has an `annotations` object:

```json
{
  "uri": "file:///project/README.md",
  "name": "README.md",
  "title": "Project Documentation",
  "mimeType": "text/markdown",
  "annotations": {
    "audience": ["user"],
    "priority": 0.8,
    "lastModified": "2025-01-12T15:00:58Z"
  }
}
```

Annotations are optional hints about how to use or display a resource, and resource templates and content blocks support them too. With `audience`, `priority` and `lastModified`, the editor can filter by intended audience, decide which resources deserve a place in context, and show modification times or order items by recency.

Next the editor asks for resource templates, which describe parameterized resources. The `cursor` is optional, and the required `_meta` fields are omitted here only to keep the example short:

```json
{
  "jsonrpc": "2.0",
  "id": 3,
  "method": "resources/templates/list",
  "params": { "cursor": "optional-cursor-value" }
}
```

This operation supports both pagination and caching. In this session the result has `resultType: "complete"`, a `resourceTemplates` array, a `nextCursor` for fetching the next page, `ttlMs` set to `300000` and `cacheScope` set to `"public"`.

The editor then fetches the README with `resources/read`. To follow later edits, it sends `subscriptions/listen` with the README's URI in the `resourceSubscriptions` filter, and the server answers with `notifications/subscriptions/acknowledged`. When the file changes, `notifications/resources/updated` arrives, and the editor issues a second `resources/read` to receive the new contents.